Security, legal, and compliance teams at a Claude Enterprise organization may want to block a request before Claude processes it, or to review what users did afterward. Anthropic offers these teams one feature for each need. Blocking happens through an HTTPS server, run by the organization or its vendor, that returns allow or deny verdicts; this feature is called Inference hooks. Reviewing happens by retrieving data such as session transcripts and files for audit and export, which is the role of the Compliance API.